**Typed inputs for built-in tool calls**

Priya is building a review panel that shows every file edit and shell command her coding agent attempts. She wrote her own interfaces for those payloads by reading logs, and she keeps finding fields she guessed wrong.

The TypeScript Agent SDK already ships these types. `ToolInputSchemas` is a union of the input types for built-in Claude Code tools, exported from `@anthropic-ai/claude-agent-sdk/sdk-tools` for type-safe tool interactions. Its members include `AgentInput`, `AskUserQuestionInput`, `BashInput`, `MonitorInput`, `FileEditInput`, `FileReadInput`, `FileWriteInput`, `GlobInput`, `GrepInput`, `NotebookEditInput`, `WebFetchInput`, `WebSearchInput` and `TodoWriteInput`.

Priya deletes her interfaces and imports the union along with the members she renders:

```typescript
import type {
  ToolInputSchemas,
  BashInput,
  FileEditInput,
} from "@anthropic-ai/claude-agent-sdk/sdk-tools";
```

One tool has no exported type. Claude Code builds the `StructuredOutput` tool's input schema from the schema passed to `outputFormat`, so nothing fixed exists to export.